**Q: I want faster Claude Opus 5.5 replies and our self-hosted Claude Managed Agents server uses Microsoft Foundry. I just add `speed: "fast"` to the agent, correct?**

No. On `foundry`, fast mode is a separate model, and the agent leaves `speed` out. The setup has three steps:

1. Deploy the `claude-opus-5-5-fast` model in Microsoft Foundry under exactly that name.
2. Add its ID to your settings file and apply the change:

   ```yaml
   models:
     settings:
       claude-opus-5-5-fast: {}
   ```

3. Set each agent's model to `claude-opus-5-5-fast`, without a `speed` field (`Speed` in C# and Go).

All requests to this model run in fast mode and cost more than the standard price. Don't set `fast_supported` on the standard `claude-opus-5-5` model, or every turn fails for agents that request fast mode.